Why might a federated token on the Claude API lack a permission that its rule seems to grant? Two limits apply at once: the federation rule's `oauth_scope` and the targeted service account's `organization_role`, and the token gets only what both permit. In the Anthropic Terraform provider that role is optional, so an account declared without it is a `developer`. More generally, a service account is just an identity, empowered by workspace memberships and by the rules that point at it.